Appending a fourth turn to a Claude API chat does not cancel the caching that was set up on the third. The new turn lands after the existing history, and prompt caching invalidates only what follows a change. Each added turn can thus build on the content cached before it, and hits accumulate over the conversation. What makes this work is that earlier `cache_control` breakpoints remain valid read points, that is, positions from which a cached prefix can still be read.